**A, B becomes A, B, D, C on a Claude Tag Bundle**

With plugins A and B on a Bundle, sending D, B, C, A yields A, B, D, C. The two kept plugins stay put, and the newcomers follow in the sequence given. A session already in progress won't pick up D or C; only sessions started afterward will. Had B been dropped, that running session might still have it. The Claude Tag API (beta, Claude Enterprise only) handles every Update Bundle Plugins request this way.